# Dynamic filtering and data handling in the web search tool

Claude's web search tool, used through `/v1/messages`, is eligible for zero data retention (ZDR) and for HIPAA readiness. ZDR restrictions apply to Covered Models. A further condition depends on the tool version and on a feature called dynamic filtering.

Dynamic filtering means that Claude writes and runs code to trim search results before they reach its context window, so that only relevant information remains. It arrived with `web_search_20260209`, is part of later versions such as `web_search_20260318`, and works with Claude 4.6 and later models and Claude Mythos Preview. The basic version, `web_search_20250305`, does not have it.

Because the newer versions use dynamic filtering, `web_search_20260209` and its successors are not eligible by default for Legacy ZDR, EFS ZDR or HIPAA readiness. The words "by default" matter, since filtering can be disabled. The control is one property placed on the web search tool definition:

```json
"allowed_callers": ["direct"]
```

With this value set, dynamic filtering is off, and so is the behavior that causes the default ineligibility. The results are then no longer filtered by code before entering context.

Platform choice can settle the version question in advance. Claude Models on Google Cloud (Google managed) and Microsoft Foundry (hosted on Azure) provide web search through the Messages API only as `web_search_20250305`, so there is no dynamic filtering to disable on either. The two Foundry hosting options differ here: Microsoft Foundry (hosted on Anthropic) also serves web search through the Messages API on all models, and it carries no listed limit to the basic version.